A social media scheduler queues up three posts for a brand manager to review. The developer built a single "Approve all" button that answers only the latest request, and the other two posts never go out.

Claude Managed Agents expects an answer for each waiting call. When several tool calls are pending, the client responds with `user.tool_confirmation` once per tool-use event that has `evaluated_permission === 'ask'`, the marker for a call awaiting the client's decision. Each confirmation names its own call through `tool_use_id`, set to that event's `id`.

The button can stay, as long as it loops. In this TypeScript SDK code, `pending` is the app's own array of the collected tool-use events:

```ts
for (const event of pending) {
  await client.beta.sessions.events.send(session.id, {
    events: [{
      type: 'user.tool_confirmation',
      tool_use_id: event.id,
      result: 'allow',
    }],
  })
}
```